**Linked banks and a move to a work plan**

Marcus, an account executive, linked his banks to Claude on his personal account to follow his household spending. That account uses his work email, and he's now preparing to move it into his employer's Claude Team workspace. He wonders where the spending view will show up afterward.

It won't show up there. The feature he uses is Personal Finance, which isn't available on Team and Enterprise plans and doesn't move when a personal account migrates to an organization. If he goes ahead, he should unlink his banks before the move, because the personal account closes when the move finishes and he can't open it again.

Unless an admin has claimed his account, Marcus can also keep both accounts. His personal account then stays active, and he can move it later from Settings > Account.